**Q: Looking for a realistic Claude tool schema with a nested object and an array, not just one string. Which fields in such a schema have to be mandatory?**

The `required` list decides that. A good model is `create_calendar_event` from Anthropic's agent tutorial, whose `input_schema` (the JSON Schema for the tool's arguments) looks like this in Python:

```python
"input_schema": {
    "type": "object",
    "properties": {
        "title": {"type": "string"},
        "start": {"type": "string", "format": "date-time"},
        "end": {"type": "string", "format": "date-time"},
        "attendees": {
            "type": "array",
            "items": {"type": "string", "format": "email"},
        },
        "recurrence": {
            "type": "object",
            "properties": {
                "frequency": {"enum": ["daily", "weekly", "monthly"]},
                "count": {"type": "integer", "minimum": 1},
            },
        },
    },
    "required": ["title", "start", "end"],
}
```

Only `title`, `start` and `end` are required. The `attendees` array of email strings is optional, as is the nested `recurrence` object, where `frequency` accepts `daily`, `weekly` or `monthly` and `count` is an integer of at least 1.